**The effort parameter and its default on Claude Sonnet 5**

The effort parameter in the Claude API tunes Claude's intelligence against token spend. It lets a developer give up some capability in exchange for faster speed and lower costs. On Claude Sonnet 5 the default value is `high`, which matches the default on Claude Sonnet 4.6. The `high` level balances token usage and intelligence for most use cases, and other levels can be tried to tune that balance further.